**Collecting tool results from turn spans for an eval**

An eval built from Claude Managed Agents traces misses data if it looks for tool results on one side of a turn span only. With the Full content mode of OpenTelemetry tracing, the agent's messages, tool uses and tool results are recorded as output, in `gen_ai.output.messages`. The messages and tool results that you send are recorded as input, together with `system.message` events and messages from other threads, in `gen_ai.input.messages`.